# Code review: disk cache for MCP-served skills

The change under review adds a disk cache to a host that loads Agent Skills from MCP servers. Comments are measured against the Skills Extension, SEP-2640 (created 2026-04-23, Final).

**Adding a cache: approved.** Hosts SHOULD cache verified skill content locally. Please fill it on demand as files are read; the current patch downloads each skill in bulk.

**Freshness check: blocking.** The patch compares a saved digest label and the file's modification time. Neither counts as verification. Content was verified once, and the bytes on disk may have changed since. For every file served from the cache, pick one of two options:

- Store it where only the host can write, which excludes the model, scripts or tools the model runs, and other users of the machine, and never modify a cached file in place.
- Recompute the SHA-256 digest from the cached bytes on each access, compare it with the entry's digest, and handle a mismatch exactly like one on a fresh read.

**Cache location: blocking.** The directory sits under a path that the host scans for filesystem skills. It MUST be excluded from every such discovery path.

**Origin lost on restart: blocking.** After a restart, the patch loads cached skills as local ones. Cached bytes never graduate to filesystem-skill trust. They remain MCP-origin after a restart and after the server disconnects, so the no-implicit-local-execution rule still applies. Under that rule, host-side code runs only with explicit per-skill user approval: hooks and frontmatter scripts are ignored or approval-gated, and the same gate covers code-execution tool calls made while the model acts on the skill, for bundled scripts and arbitrary commands alike.

**Server removal: requested.** When the user removes a server, the host SHOULD delete that server's cached skill content.